**Before kicking off a long agent job, I'd love a heads-up on duration. Can Claude Opus 5.6 tell me how long it'll need?**

Yes, just ask. Claude Opus 5.6 can estimate how long its own work will take with no prompt changes, whether the question covers a single task or a whole roadmap.

Keep two things in mind. The estimates are rough, and they usually assume that the model itself does the work. That assumption suits your agent job. It doesn't suit a plan that people will carry out, so state that in the prompt when it applies:

```text
Estimate how long this roadmap will take. Two developers will do the work, not you.
```